**Q: Installed Anthropic's Operations plugin. How do I start a runbook?**

Type the slash command `/runbook` and follow it with the name of the process or task you want documented. The skill's usage line is:

```
/runbook $ARGUMENTS
```

Here `$ARGUMENTS` stands for the text you put after the command, and the skill's argument hint describes it as "<process or task name>". For a monthly backup check, for instance, you would write the name of that task after `/runbook`. The command comes from the runbook skill in Anthropic's anthropics/knowledge-work-plugins repository, and like the plugin's other commands it works standalone from the context and details you supply.